**Q: Any rules of thumb for the opening sentence of a Claude prompt?**

Two principles apply: clarity and directness. Anthropic's "Building with the Claude API" course on Claude Academy recommends both for the first line of a prompt. In practice, you write that line in simple language that leaves no room for ambiguity about what you want Claude to do. Clarity covers the wording, so the task is stated plainly and up front. Directness covers the structure, so the line is an instruction that begins with an action verb. "Write three paragraphs about how solar panels work." satisfies both principles, because the words are simple and the requested action comes first.